# Worked example: two Claude Code plugins with the same name

A developer has installed a plugin called `formatter` from a marketplace named `my-marketplace`, and another `formatter` from one named `team-tools`. She tries to update by bare name:

```bash
claude plugin update formatter
```

Claude Code matches a bare name against installed plugins, and here it finds two from different marketplaces. The command refuses the update and lists the qualified `plugin-name@marketplace-name` commands to run instead.

To choose between them, she looks at the JSON listing:

```bash
claude plugin list --json
```

The result is an array with one object per installation. Four fields are always present: `id`, `version`, `scope`, and `enabled`, the last being whether the plugin is enabled in her merged settings. Any other field appears only when it applies. Trimmed to those four, her two entries read:

```json
[
  { "id": "formatter@my-marketplace", "version": "1.0.0", "scope": "project", "enabled": true },
  { "id": "formatter@team-tools", "version": "2.0.0", "scope": "user", "enabled": false }
]
```

For marketplace installs, `id` has the form `name@marketplace`, which is the qualified form the update command asked for. Other suffixes mark plugins that load differently: `@inline` for session-only plugins, `@skills-dir` for skills-directory plugins, `@synced` for plugins synced from claude.ai, and `@builtin` for built-in plugins.

She picks the enabled one and passes its `id`:

```bash
claude plugin update formatter@my-marketplace
```

The new version loads in her next session, or after she runs `/reload-plugins` in the current one.